**Q: My plugin fetches tasks through MCP one ID at a time in a loop. My hunch is that one filtered query would be better. Correct? And do I need to manage connections myself?**

Your hunch matches the plugin-dev mcp-integration skill for Claude Code, which recommends batching similar requests when possible:

```
# Good: Single query with filters
tasks = search_tasks(project="X", assignee="me", limit=50)

# Avoid: Many individual queries
for id in task_ids:
    task = get_task(id)
```

On connections, the skill's performance notes describe lazy loading: MCP (Model Context Protocol) servers connect on demand. Not all servers connect at startup, the first tool use triggers the connection, and connection pooling is managed automatically, so that part isn't yours to handle.